**Setting up a CI pipeline that calls Claude. Which kind of credential should it use, and is it the same one as for local development?**

They differ, because a Claude Platform credential is picked by where the code runs.

- **Your own machine:** sign in with the CLI, Anthropic's `ant` command.
- **CI, or a server with an identity provider:** use Workload Identity Federation.
- **Anywhere that neither option works:** use a Developer API key. A tool that needs a key is the typical example.

So your pipeline gets Workload Identity Federation, and your local development gets the CLI sign-in. The Developer API key is the fallback for cases that those two don't cover, so check whether one of them fits before you create a key.